Securing an endpoint that receives Zoom webhooks comes down to one ordering rule: check the request signature first, and handle the event only if the check passes. That advice appears under "Webhook Verification" in `skills/rest-api/references/authentication.md`, a reference file of the partner-built Zoom plugin for Claude in the anthropics/knowledge-work-plugins repository. Its wording is: "For webhook security, verify the request signature". The sample code that follows reads `req.body` as the event only after the signature has been confirmed.